**`thinking` blocks must come back unchanged**

The `thinking` content block, where Claude's reasoning appears in a Claude API response, carries a rule for agents that combine thinking with tools. Each such block has to be returned to the API exactly as it was received when the agent sends its next request in the tool loop. A loop that edits the blocks, or reconstructs them from parts, gets a 400 error. In the Python SDK, adding the response's `content` list to the history untouched keeps every `thinking` block intact.